**`"skill_id": "xlsx"` with type `anthropic`**

`"skill_id": "xlsx"` selects Anthropic's pre-built Agent Skill for Excel files in a Claude Messages API request. It goes in the `skills` list of `container`, and the request must also include the code execution tool, which Skills require. In Python:

```python
response = client.messages.create(
    model="claude-opus-5-6",
    max_tokens=4096,
    container={
        "skills": [{"type": "anthropic", "skill_id": "xlsx", "version": "latest"}]
    },
    messages=[
        {
            "role": "user",
            "content": "Create an Excel file with a simple budget spreadsheet",
        }
    ],
    tools=[{"type": "code_execution_20250825", "name": "code_execution"}],
)
```

Next, extract the file IDs from `response` and download the files with the Files API.